**I run long tasks in Claude Code on a Max plan. Which of the May 28, 2026 changes touched me, and which were still experimental?**

Three Claude Code changes shipped that day, alongside Claude Opus 4.8.

- **Fast mode default:** Max plan users began defaulting to fast mode on Claude Opus 4.8. This one was tied to your plan.
- **Auto mode:** it was expanded to more users for long-running tasks, which matches your kind of work.
- **Workflows:** these let you define and run multistep agentic plans, and they arrived as a research preview.